**Does every model in `fallbacks` need async tool support, or is that only checked if a fallback actually gets used?**

Every model in the list needs it. The Messages API validates the request before it calls Claude, so one unsupported entry in `fallbacks` is enough to produce a 400 `invalid_request_error` containing `uses async tools, which that model does not support`. This check applies to requests that use async tools, meaning they have the wait tool, a running result, or a late result.

Go through the list model by model. Drop each one that doesn't support async tools, or swap in a model that does. If that leaves no models at all, omit the `fallbacks` field from the request.